**Auction day, and the listing copy lags behind**

Staff at a livestock auction house use a Claude-powered tool to write up each lot moments before bidding opens. The write-ups are good, but the text is still appearing when the auctioneer is ready to start. The owner says that paying more per write-up is fine if it finishes sooner.

That trade is what fast mode offers on Claude Platform: up to 2.5 times more output tokens per second, at premium pricing. Output tokens are the pieces of text Claude generates, so the gain is in how quickly the response is produced.

Three conditions belong in the decision. Fast mode works only on supported models, so the developer must confirm that the tool's model is one of them. The 2.5 figure is an upper bound. And the price is higher than standard, so it belongs on the time-critical write-ups.